For months, a genealogy app has had Claude draw family timeline charts in a sandbox, and the developer never wrote a cleanup job. He assumed everything from those runs expired by itself after a month, yet a chart generated in the spring still downloads in the autumn.

Two retention rules apply to the Claude API's code execution tool, and he was thinking of only one. Container data, meaning execution artifacts, uploaded files and outputs inside the sandbox container, is retained for up to 30 days. Files that code execution creates in the Files API, where generated files are kept for download, persist until you delete them. The spring chart is such a file, which is why `GET /v1/files/{file_id}/content` still returns it.

If the app should keep only recent charts, it has to track the file IDs and delete the old files itself.